An event-catering company's admin page lists what happened across its Claude organization. The developer wants every row to have an "open the text" link and assumes that the same coverage applies to events and to content.

The Claude Compliance API has two parts with different reach. The Activity Feed, read at `/v1/compliance/activities` with the `read:compliance_activities` scope, surfaces administrative and resource events organization-wide. The content endpoints serve Claude Enterprise data only. They cover chats, files, projects, project attachments, local session transcripts (sessions on users' machines) and remote session transcripts (sessions in the cloud).

The page can therefore take its rows from the Activity Feed, but it should offer the link only for Claude Enterprise content. Prompt text and model responses from Claude Console or from API-key workloads are not included, except for a flagged message that the Safety Cases API returns.